OpenAI SDK compatibility and Claude Managed Agents each depart from the Messages API in how Claude's thinking is configured. The compatibility endpoint answers the `type` value `"adaptive"` with a 400 error. Managed Agents takes the choice away entirely: an agent has no `thinking` field, and the platform applies adaptive thinking, in which Claude determines whether and how much to think. On Claude 4.5 models, Managed Agents uses extended thinking instead, against a fixed token budget that developers can't change.